# Troubleshooting: the Claude apps gateway won't start after an `oidc` change

**Symptom.** You edited the `oidc` section of `gateway.yaml`, which configures sign-in through your identity provider (IdP), and the Claude apps gateway no longer boots. Work through the causes that match your edit.

**You added `groups_jsonpath`.** This key replaces `groups_claim` when the IdP sends roles in a list of objects, such as one entry per application. A gateway older than v2.1.331 fails to boot with it. Check the version of every replica, not just one.

**You switched to `token_endpoint_auth_method: private_key_jwt`.** This setting is for IdPs that authenticate OAuth clients by certificate, such as Microsoft Entra with certificate credentials, and it needs Claude Code v2.1.284 or later on the gateway server. Check these points:

* *A leftover secret.* With `private_key_jwt`, a `client_secret` in the file makes the gateway refuse to start. Delete it.
* *An unsuitable key.* Only an unencrypted RSA private key of 2048 bits or more, in PKCS#8 or PKCS#1 PEM form, is accepted.
* *A path instead of contents.* In the `client_assertion` block, `private_key_pem` and `certificate_pem` hold PEM text. Load a mounted file with a reference such as `${file:/etc/gateway/idp-client.key}`.
* *A chain or a mismatched pair.* `certificate_pem` must be one PEM certificate without the rest of its chain, and its public key must match `private_key_pem`.

**Not a boot failure: certificate dates.** An expired certificate, or one that isn't valid yet, does not block startup. The gateway comes up and logs a warning that sign-ins and refreshes will fail until you replace the certificate. If the gateway is running but developers can't sign in, look for that warning in the boot log.